Before a team training day, engineering manager Hana needs a whiteboard checklist so that twelve developers can each give their agent one new ability. The team is using Anthropic's agent-sdk-workshop repository, written for the Agent SDK in Python.

Adding a tool to the workshop's shared library takes four steps:

1. Open `02-breakouts/_shared/tool_library.py`.
2. Write an `async def` function decorated with `@tool`, either in the category that fits or in a new block.
3. Register it by putting the function in a category's `create_sdk_mcp_server()` tools list and putting its full name in `TOOL_CATALOG`, the dict at the bottom of the file.
4. List the category in `TOOL_CATEGORIES` in a breakout's `config.py`.

The last edit looks like this:

```python
TOOL_CATEGORIES = ["knowledge", "notifications"]
```

Once the breakout is re-run, the tool is live.